**Model training for Claude**

Model training is the process by which large language models such as Claude learn the patterns and connections between words and content. The material includes text, images and multimedia, and the training matters for the model to perform effectively and safely. According to Anthropic, the resulting models do not store text like a database, and they do not simply "mash-up" or "collage" existing content. Once trained, they have no access to the original training data and do not pull from it.